A developer who wants faster or cheaper Claude responses has different controls depending on the product. For an agent in Managed Agents, the control is the effort setting on the agent's model, because thinking (reasoning ahead of the answer) can't be switched off there. Getting a response with no up-front reasoning is possible on just one product, the Messages API, and only with models that allow turning off thinking.